Every morning, the developer of a warehouse label-printing utility opens a fresh PowerShell window and finds that her Claude API commands no longer finish themselves. Yesterday they did. Her workaround is to dig the setup line out of her history and run it again.

That line enables shell completion for the `ant` CLI, the command-line tool for the Claude API:

```powershell
ant '@completion' pwsh | Out-String | Invoke-Expression
```

Two details matter in PowerShell: `@completion` is written in quotes, and the shell name is `pwsh`. The command turns completion on, but making it persist across sessions takes a separate step, which appends the generated script to her PowerShell profile:

```powershell
ant '@completion' pwsh >> $PROFILE
```

After she runs that second command, completion for `ant` carries over to later PowerShell sessions, and the morning search through her history is no longer needed.